**Limiting a Microsoft 365 tool for everyone in a Claude organization**

To make one rule apply to all members, a Team or Enterprise admin picks **Always allow**, **Always ask**, or **Blocked** in the row of a Microsoft 365 connector tool. An empty tool list means the admin's own Microsoft account has to be connected before limits can be set. The path begins at **Organization settings > Connectors** in Claude, continues through the menu in the **Microsoft 365** row to **See details**, then to the **Tools** or **Configuration** tab where tabs exist. The area to find is **Tool permission restrictions** or **Tool permissions**.